**I've learned that Claude Tag checks channel, workspace, Slack defaults, then wider Bundles and stops at the first match. Is there anything that breaks that order?**

Three things depart from it in Anthropic-hosted environments. First, when an allow entry admits a request, the request usually still picks up a matching Bundle credential from a wider level. Second, read-only domain entries, those with `read_only` set to `true`, may carry their own priority, and the API doesn't reveal it. Third, a channel set to channel-only access gets no use of credentials from its workspace or from any level above that. Check these when Agent Proxy's result surprises you. The Claude Tag API that manages the entries is a beta for Claude Enterprise organizations only.